Every call from Samuel's small startup suddenly returns HTTP 400. His cofounder assumes that the company card has expired and heads for the payment settings.

Samuel reads the response body first. The Claude API's Messages API (`POST /v1/messages`) has put `organization_on_hold` in `error.details.error_code`, which rules out the payment theory. This code means that Anthropic has disabled the organization for trust and safety reasons. An organization disabled for any other reason, such as billing, does not get this code.

The next step is in the error itself. When `appeal_url` is present, it is where the organization can appeal. The field is not always included, so any code that shows the link to an administrator should check for it first.